`thinking-binding-controls-2026-08-01` is the Claude API beta header that switches on reporting of dropped thinking blocks. Send it, and every Messages API response from a thinking-capable model contains `input_transformations` at the top level of the body, beside `usage`. Leave it off, and that field does not exist in the response, so a thinking block removed on a preserved-thinking model such as Claude Fable 5.2 goes unreported.

```http
POST /v1/messages
anthropic-beta: thinking-binding-controls-2026-08-01
```